Picture a platform with a mixed customer list, some eligible and some not. One workspace can't carry Claude requests for both groups, because Enterprise Frontier Safeguards (EFS), in beta for customer traffic, covers every request in a workspace where it is on, and ineligible customers can't receive it through the platform. The eligible, approved customers use a workspace with the feature on. The rest are routed through a separate workspace with EFS off.